JSON that won't parse at the beginning of a streamed structured outputs response can mean that a refusal interrupted the first model. The incomplete output can sit ahead of the `fallback` block, so take the last `text` block as the result. A separate risk affects the tool runner: its stream can fail once a fallback has happened, whereas non-streaming use works. Both issues arise when a Claude API request streams with `fallbacks` set, which enables server-side fallback (beta).